To build the URI for a file in an Agent Skill served over MCP, join the location of the skill's directory to the file's location inside that directory. The file `examples/email.md` in a skill located at `acme/billing/refunds` becomes `skill://acme/billing/refunds/examples/email.md`, and `scripts/extract.py` in `pdf-processing` becomes `skill://pdf-processing/scripts/extract.py`. The directory part can have a single segment or any number of them, with `/` as the separator throughout. SEP-2640 (MCP Skills Extension, created 2026-04-23) calls the directory part `<skill-path>` and the root-relative part `<file-path>`.